**Briefing: the PR checklist in the `coding-agent` example of terraform-provider-anthropic**

Anthropic's GitHub repository `anthropics/terraform-provider-anthropic` has an `examples` directory, and its README describes each example as a complete configuration that can be copied and run. The examples fall into two groups, Organization and Claude Managed Agents. One of the Claude Managed Agents examples is `coding-agent`, which creates an agent with MCP servers, a vault, a skill, a memory store and a custom tool. Running it takes an API key or profile for the target workspace, as with the other Managed Agents examples apart from `bedrock`, which needs AWS credentials.

Among the files of `coding-agent` is a short sample checklist for pull requests (PRs). Its path is `examples/managed-agents/coding-agent/backend-conventions/CHECKLIST.md`, and its full text is:

```markdown
# PR checklist
1. `pnpm lint && pnpm test` is green locally.
2. New behaviour has a test that fails without the change.
3. The PR description says why, not just what.
```

Each of the three items looks at a different part of a pull request. The first concerns the state of the code: the lint command and the test command both pass on a local run. The second concerns the tests themselves, and asks that any new behaviour be covered by a test that would fail if the change were absent. The third concerns the written description, which has to give the reason for the change in addition to listing what was changed.